**`/effort` and the default changed in Claude Code 2.1.94**

`/effort` is the Claude Code command that controls the effort level. In version 2.1.94, the default for that level was changed from medium to high. The change applied to specific groups: API-key users, users on Bedrock, Vertex or Foundry, and Team and Enterprise users.